A dental clinic's phone assistant carries a long set of scheduling rules. Each morning the first caller hears an awkward pause before it speaks, while later callers get prompt replies. The developer has been placing a fake call at opening time to hide the delay.

The Claude API offers a direct way to do this, called pre-warming the prompt cache. The app sends a request with `max_tokens: 0` at startup, or on an interval. The API runs prefill, the step in which the prompt is read, and writes the cache at the `cache_control` breakpoint, the marker that ends the prefix to be cached. With the scheduling rules in the system prompt and the marker on them, the first real request finds the entry in place and avoids cache-miss latency. The entry's TTL (time to live) still applies, so the call belongs shortly before the lines open.